The `ccr_session_deleted` activity marks the removal of a session in the cloud and can be a late arrival in the Claude Compliance API Activity Feed. After the Compliance API or the organization's retention policy deletes the session's chat, hours or days may pass before it shows up. Its `created_at` still reflects the moment of deletion. Collecting it means querying earlier time windows a second time and using `id` to drop duplicates. No such activity is produced when a session is deleted because a user deleted a scheduled task.